Before recommending a tool to her clients, an independent consultant wants to see which standards and regulations it names, since her clients work in different industries.

The compliance-tracking skill in Anthropic's Operations plugin, from the GitHub repository anthropics/knowledge-work-plugins, has a table titled "Common Frameworks" with five entries. They are SOC 2, ISO 27001, GDPR, HIPAA and PCI DSS. Each row gives a focus: service organizations for SOC 2, information security for ISO 27001, data privacy (EU) for GDPR, healthcare data (US) for HIPAA, and payment card data for PCI DSS. A third column lists key requirements for each framework. The consultant can read those five rows in `operations/skills/compliance-tracking/SKILL.md` and compare them with the frameworks her clients have asked about.